**Availability sheet: model, platform and SDK for Resumable Messages**

Resumable Messages let Claude finish a paused response in a later request by means of a resumption token. Three lookups tell you whether a deployment can use them.

**1. Model**

| Family | Supported IDs |
|---|---|
| Opus | claude-opus-5-6, claude-opus-5-5, claude-opus-5, claude-opus-4-8 |
| Sonnet | claude-sonnet-5-6, claude-sonnet-5-5, claude-sonnet-5 |
| Haiku | claude-haiku-5-5 |
| Fable | claude-fable-5-2, claude-fable-5-1, claude-fable-5 |
| Mythos | claude-mythos-5-2, claude-mythos-5-1, claude-mythos-5 |

**2. Platform**

The status is beta on all of them: the Claude API, Amazon Bedrock, Claude Platform on AWS, Claude Models on Google Cloud (both Anthropic managed and Google managed) and Microsoft Foundry. AWS GovCloud is excluded on Amazon Bedrock, and bedrock-runtime supports InvokeModel but not Converse. Use falls under your agreement with Anthropic, such as the Commercial Terms of Service, and the Beta Services section of the Service Specific Terms.

**3. SDK helper for automatic resuming**

| Language | Helper | Applies to |
|---|---|---|
| Python | `BetaAutoResumeMiddleware` | `client.beta.messages` |
| TypeScript | `betaAutoResumeMiddleware()` | `client.beta.messages` |
| C# | `BetaAutoResumeHandler` | `client.Beta.Messages` |
| Go | `betaresumption.WithResumes()` | `client.Beta.Messages` |
| Java | `BetaAutoResumeInterceptor` | `client.beta().messages()` |
| Rust | `beta_max_resumes()` | `client.beta().messages()` |

PHP requests that are resumed automatically go through `$client->beta->messages`.

**What the sheet cannot promise**

A supported model on a supported platform still may not produce a token. The API can pause a turn and return one when a response stops at `max_tokens`, at the server timeout, or with `pause_turn`. The feature is intended for long responses, however, and a short response might come back without a token.